**403 `Permission denied` versus other 403 messages**

`Permission denied` on a 403 during MCP tunnel setup in Claude Enterprise calls for running setup with a new token. It means that you stored another API key, or that your plan or compliance configuration rules out tunnels. A 403 with a different message doesn't respond to a new token. For those, check each restriction that your organization uses, such as the IP allowlist and Tenant Restrictions. One 403 has its own route: `Tunnel management API is not enabled` goes to your Anthropic account team.